**Floating-point `progress` and `total` in MCP**

`progress` and `total` are the numeric values in a Model Context Protocol (MCP) progress notification: the first is the progress so far, and the second is the optional total. Specification version 2026-07-28 says that both MAY be floating point. A server can therefore report 0.2, then 0.6, then 1.0 against a total of 1.0. The first of those notifications would have these `params`:

```json
{"progressToken": "abc123", "progress": 0.2, "total": 1.0}
```